**Messages API, OpenAI SDK compatibility, and the rest: Linked billing coverage**

The Messages API (`/v1/messages`) can charge a linked customer's organization through Linked billing, a beta Claude Platform OAuth feature, unless the request uses billable code execution. OpenAI SDK compatibility (`/v1/chat/completions`) can charge one as well. Neither Message Batches nor Claude Managed Agents has that ability. If you'd like customer billing on an endpoint that lacks it, [Anthropic support](https://support.claude.com/en/articles/9015913-how-to-get-support) takes those requests.